**Request headers of List Skills**

List Skills (`GET /v1/skills`), in the beta part of the Claude API, accepts three optional headers. `anthropic-version` is a string, such as `2026-10-21`. `anthropic-beta` is an array of `AnthropicBeta` values. `anthropic-workspace-id` is a string. The call below sets the version header alongside an `Authorization` header that carries the API key, and leaves out the other two:

```bash
curl https://api.anthropic.com/v1/skills \
    -H 'anthropic-version: 2026-10-21' \
    -H "Authorization: Bearer $ANTHROPIC_API_KEY"
```